**A veterinary booking bot with two separate bugs**

The bug tracker for a clinic's appointment bot lists two complaints. Calls to the booking function sometimes miss the pet's name, and the final visit summary sometimes can't be loaded into the calendar view.

Claude API structured outputs consist of two features, and each bug maps to one. Strict tool use (`strict: true` on a tool) holds the inputs that Claude passes to that tool to its schema. JSON outputs (`output_config.format`) control the format of Claude's own response, which suits the summary.

```json
{
  "name": "book_visit",
  "description": "Call this when the user asks to book an appointment",
  "strict": true,
  "input_schema": {
    "type": "object",
    "properties": {"pet_name": {"type": "string"}},
    "required": ["pet_name"],
    "additionalProperties": false
  }
}
```

Neither feature is available for Claude Fable or Claude Mythos models in a CMEK organization.